**Fork pull requests and where the MCP publish job runs**

On a public GitHub repository, a pull request opened from a fork may manage to schedule work onto machines the project attaches to GitHub Actions itself. That is a risk for the job holding the credential that publishes to the MCP Registry (in preview), and environment secrets, branch rules or required reviewers do not remove the recommendation. For the publish job in a public repository, avoid self-hosted runners.